**Which External Storage status reports that removal has begun**

Whether a delete has begun removing Anthropic External Storage, a bucket in an organization's own cloud account, is reported under a single status in Terraform. The `active`, `available` and `pending_configuration` schemas have no such flag. The flag is the read-only Boolean `removal_started`, and the schema that holds it, alongside `healthy` and `last_checked_at`, is `status.draining` in the `anthropic_beta_external_storage` data source of the Anthropic Terraform provider.